**"Use Google Workspace connectors": admin setup steps**

The Claude support article "Use Google Workspace connectors" describes the setup steps that a Google Workspace admin follows for Claude's Google Workspace connectors. These connectors are integrations between the Claude apps and Google Workspace. The same article also covers editing Google Docs, Sheets, and Slides live. Its address is https://support.claude.com/en/articles/10166901-use-google-workspace-connectors.